**Getting an ID for an end customer on the Claude API**

When a platform makes Claude API requests on behalf of one of its end customers, the identifier to send on those requests is a user profile ID, a string such as `uprof_011CZkZCu8hGbp5mYRQgUmz9`. To obtain one, the platform registers the customer and reads `id` from the profile that comes back. The registration call is a POST to `/v1/user_profiles`, and the operation is named Create User Profile.